**Q: Say a small business gets MCP features from two different SaaS vendors. How does a client find both from the business's domain?**

SEP-2127, the Model Context Protocol proposal created on 2026-01-21, gives this example. Restaurant A uses a reservations SaaS for MCP-powered bookings and a jobs SaaS for MCP-powered job listings. The restaurant advertises the two relevant Server Cards (documents describing how to connect to an MCP server) in an AI Catalog on its own domain:

```
restaurant-a.com/.well-known/ai-catalog.json
```

Each platform exposes one Server Card per entity that it hosts. The reservations SaaS has one card for Restaurant A, one for Restaurant B, and so on, while the jobs SaaS has one for Restaurant A and one for Coffee Shop B.